Playgrounds made by Anthropic's Playground plugin are interactive HTML files that follow a simple workflow. First the user adjusts the controls on the page. The user then explores visually, looking at the live preview. Last, the user copies the prompt that the playground has generated and brings it back into Claude.